Claude Tag joins a Slack group DM (a direct message among several people) when Claude is picked as one of the people at the time the conversation is started. After that, a member mentions `@Claude` together with a request:

```text
@Claude draft a rollout checklist for the pricing page change.
```

The answer arrives in a thread under that message. An admin decides who can use Claude, and that decision applies to group DMs just as it does to channels.